To open each Claude Code session on Sonnet 5 and have it work at a higher effort level than its default of `high`, two entries in `settings.json` are involved. The effort goes under the model's own name, as `xhigh`, inside `modelSettings`. The starting model is a separate top-level key called `model`. Both can live in a developer's `~/.claude/settings.json`:

```json
{
  "modelSettings": {
    "claude-sonnet-5": { "effortLevel": "xhigh" }
  },
  "model": "claude-sonnet-5"
}
```